A verified organization using Claude Mythos 5.2 through the Messages API may want responses to be produced more quickly and be willing to pay extra for that. Claude Platform offers this trade for Claude Mythos 5.2: output arrives faster, and the price is a premium one. The feature to look for is called fast mode.